A freight broker runs its quoting service in Java and its operations scripts in shell with cURL. The lead developer wants one reference that helps a coding assistant with both, including a hosted agent planned for later.

The `claude-api` skill, an open-source Agent Skill that gives Claude reference material for the Claude API, covers both cases with one difference. For Java, and equally for Python, TypeScript, C#, Go, PHP and Ruby, it documents the Messages API SDK, the tool runner (a beta part of its tool use guidance) and Claude Managed Agents (Anthropic's beta surface for server-managed stateful agents).

For cURL, the skill covers the Messages API and Managed Agents (beta), while the tool runner is not applicable. The developer can therefore ask about the beta tool runner for the Java service, but not for the cURL scripts.